Jorge, a construction project manager, asked Claude to summarize twenty subcontractor emails and wants to share the chat with his site foreman. He is about to paste the summary into a fresh chat so that the raw messages don't come along.

The extra step isn't needed for that purpose. In a chat that uses the Microsoft 365 connector for Claude with a work or school account, visibility depends on who is looking. Jorge, as the user who requested the chat, sees both the tool call results (the data the connector returned) and Claude's response. Other users shared on the chat see only Claude's response, including whatever email content Claude worked into it.

Files are the exception to check before sharing. Members of Jorge's organization may also be able to open Microsoft 365 files that Claude gave him in the chat.